An in-house lawyer at a sportswear company keeps an eye on marks that come close to the company's own. When he runs a search, he first wants to know how many hits there are. Then he wants to read what products each one covers before deciding which deserve a full read.

The Clarivate IPOne CompuMark Trademarks plugin in the Claude marketplace describes support for each step. Its listing says that users of the Clarivate IPOne CompuMark Trademark MCP server can quickly assess result volumes, retrieve record details, access goods text, and open full-text records.

He could size the result set, pull details on the relevant records, read their goods text, and open the complete records that matter. The listing says these abilities make the server "a strong fit for brand clearance, watch support, and trademark research workflows."